**Dollars per full run and the app's provider**

Dollars per full run is the figure in an eval estimate obtained by multiplying tokens by per-token prices. The prices must be those of the provider that serves the Claude-powered app. First-party Claude API pricing holds only for first-party use. An app that runs on Bedrock, Vertex or any other provider needs that provider's rate card, meaning its own list of per-token prices.